**The data retention exemption application: who, what and where**

The data retention exemption is something an organization applies for.

- **Who:** organizations that already have Legacy ZDR, the legacy zero data retention arrangement.
- **What:** use of supported Covered Models under Legacy ZDR, for internal use. Covered Models otherwise require 30-day retention; they are Claude Opus 5.6 and versions 5.2, 5.1 and 5 of Claude Fable and Claude Mythos.
- **Where:** the application covers the Claude API, Claude Platform on AWS, and Claude Models on Google Cloud (Anthropic managed).